A bug at a theater ticketing company put spaces into tracking codes and doubled the length of some refusal messages. The developer spent the morning afraid that every malformed block from the Claude screening service had been thrown away, letting those requests through.

They weren't. In Inference hooks, a Claude Enterprise feature in which Anthropic asks the organization's AI security server for a verdict, a formatting problem never discards a deny. A `deny_reason` over 500 characters is truncated. A `reference_id` that breaks its limits (at most 50 characters from `[A-Za-z0-9._:/-]`) is silently dropped. The `action` is honored either way.

The cost of the bug was missing identifiers, with no error to signal it. This leniency covers only those fields: a reply that isn't HTTP 200 with a parseable verdict counts as a webhook failure instead of a deny.